**`claude-mythos-5-2`, `claude-mythos-5-1` and `claude-mythos-5`**

`claude-mythos-5-2` identifies Claude Mythos 5.2, `claude-mythos-5-1` identifies Claude Mythos 5.1, and `claude-mythos-5` identifies Claude Mythos 5. Claude Models on Google Cloud (Anthropic managed), the Claude API run by Anthropic and reached through your Google Cloud project, offers all three. Each one is offered with limited availability, a label that no other family on the offering's model list carries.